Last month's lesson-planning agent works well, so a music academy's developer selects it when starting a session and looks for somewhere to plug in the academy's internal repertoire server.

That approach doesn't work in this dialog box. On the Claude Console's Sessions page (`platform.claude.com/sessions`), **Create session** can add MCP servers only to a new agent. This applies to servers behind an MCP tunnel, the Claude Platform research preview that routes traffic to MCP servers in a private network.

To give a Claude Managed Agents session the repertoire tools, the developer opens the **Agent** dropdown menu, selects **Create new agent**, and types something like "Repertoire planner" in the **Name** field. The tunneled server is then added under **MCP servers**, and clicking **Create session** saves the new agent.